Testing and evaluation is the final step of the Claude Cookbook guide "Classification with Claude" (May 19, 2024). Once the classification system is built, the guide iterates over the test queries and classifies each one with the classification function. It then compares the predicted categories with the expected categories. Analyzing these results shows how effective the system is and identifies areas for improvement. The test set for the guide's insurance support ticket classifier contains 68 examples.